Claude, as described on Anthropic's Claude for sales page, returns finished sales material that is ready for a person to review. The page names three kinds: account briefs, proposal decks built in the sales team's own template, and Friday forecasts. According to Anthropic, this content comes with citations linked to sources, and the page groups it under the heading "Polished content, ready for review."